**Q: A coworker says our company can use self-hosted Claude Managed Agents, but when I look I only get a notice about requesting access. Is there a signup form somewhere?**

Access to self-hosted Claude Managed Agents is requested through your Anthropic account team, so that is who to contact if your company doesn't have it yet.

Your coworker's remark suggests the other case, though. If you belong to a Claude Console organization that already has access, sign in to the Claude Console at https://platform.claude.com and switch to that organization. After switching, reload the page that showed you the notice.